The `extensions` field was introduced into Model Context Protocol (MCP) client and server capabilities by SEP-2133, the extensions proposal created 2025-01-21. It is a map whose keys are extension identifiers, in the form `{vendor-prefix}/{extension-name}`, and whose values are settings objects. Every extension specifies the schema of its own settings object. An empty object means there are no settings:

```json
"extensions": {
  "io.modelcontextprotocol/ui": {}
}
```